**Q: I run a small sales and support team on NetSuite. We juggle leads, order problems and pricing rules all day. Does the NetSuite SuiteSkills plugin for Claude have anything aimed at us?**

The skill meant for that work is `netsuite-suiteskills-customers-sales`, one of five skills in the NetSuite SuiteSkills plugin in the Claude marketplace. Its description says to use it for Customers & Sales. The tasks it names include Advanced Pricing Price Rule Review, Customer Service Order Triage, Customer Support Assistant, Knowledge Base Quality Assistant and Lead Management Assistant. Going by those names, leads fall under Lead Management Assistant, order problems under Customer Service Order Triage, and pricing rules under Advanced Pricing Price Rule Review.